**Q: Is parallel tool use something I have to switch on? I'm building a research assistant on the Claude API and I'd like it to run several searches at once instead of one after another.**

You don't have to prompt for it. Claude's latest models already issue independent tool calls in parallel, meaning calls where none needs another's result. In a research task, they fire off multiple speculative searches together. When they need to understand a codebase or a set of documents, they read several files at once so that context builds faster. They also run bash commands side by side. Watch that last one, because parallel bash commands can bottleneck the performance of your system. The behavior is steerable through your prompt, so you can push it higher or tone it down.